Two complaints reach the studio where Mei works on a fantasy game for kids. The game's characters talk with players through Anthropic's API. One parent says a conversation wandered into material unsuitable for a ten-year-old. Another asks how the studio would even find out when something like that happens, and Mei has no good answer.

Anthropic's guidelines for organizations serving minors suggest a measure for each complaint. Content moderation and filtering serves to block inappropriate or harmful content, which responds to the first parent. Monitoring and reporting mechanisms serve to identify and address potential issues, which responds to the second. Both are examples of the additional safety features that an organization should implement itself and tailor to its use case. The studio knows how its players talk to the characters, so it is best situated to shape the filters and the reporting process.